Choosing the geography for Claude inference does not rule out zero data retention or HIPAA readiness. The Claude Platform feature that provides this choice, data residency, qualifies for both, though Covered Models carry restrictions under zero data retention. Not every model offers it: only select ones accept the `inference_geo` parameter, and older models that lack support answer with a 400 error when a request includes it.